**Two connections, one stream: the architecture of Zoom RTMS**

Zoom Realtime Media Streams (RTMS) gives a backend access to live data from Zoom meetings, webinars and Video SDK sessions. The `zoom-rtms` skill, part of the partner-built Zoom Plugin for Claude in the anthropics/knowledge-work-plugins repository, describes RTMS as a two-phase design built on two separate WebSocket connections. The skill states that it is based on Zoom RTMS SDK v1.x and official documentation as of 2026.

The first connection is the Signaling WebSocket, which acts as the control plane. Authentication, the handshake, heartbeats and start/stop control travel over it. The second is the Media WebSocket, the data plane, which carries the actual audio, video, transcript, chat and screen share data.

Although their jobs differ, the two connections share two obligations. The first is a signature, which the skill says is required for both the signaling handshake and the media handshake. Its format is:

```
HMAC-SHA256(clientSecret, "clientId,meetingUuid,streamId")
```

The middle value depends on the Zoom product. A Video SDK integration puts `session_id` in place of `meetingUuid`. A webinar integration still uses `meeting_uuid`, not `webinar_uuid`.

The second obligation is the heartbeat, a keep-alive exchange that the skill calls mandatory. On the signaling connection the client receives a message with msg_type 12 and must answer with msg_type 13. The media connection follows the same pattern. If the client fails to respond, the connection is closed.